Interactive sign-in is the only case in which this Claude Desktop on third-party (3P) provider needs `login.microsoftonline.com`, the host for Entra ID auth. Model inference goes to `<resource>.services.ai.azure.com` by default, or to the host named in `inferenceFoundryBaseUrl` if an admin has set that URL. These are the firewall entries to plan for when the configured provider is Microsoft Foundry.